Working from a shared coworking space, Leila shortens a command she copied for running an MCP testing tool. She trims the port option to `-p 6274:6274`, reasoning that the container already listens on all addresses and the longer form must be redundant.

It isn't. The MCP Inspector Docker image sets `DANGEROUSLY_BIND_ALL_INTERFACES=true` because a container has to bind the wildcard address to be reachable through `-p`. That setting covers the container's interfaces, not the host's. A bare `-p 6274:6274` publishes on every host interface, which places two things on Leila's local network: a backend that spawns processes, and the page that discloses its token.

Every port she publishes keeps the `127.0.0.1:` prefix:

```bash
docker run --rm -p 127.0.0.1:6274:6274 ghcr.io/modelcontextprotocol/inspector
```